**The Changes pane in multi-repository cloud sessions**

The Changes pane in Claude Code on the web was improved for cloud sessions with several repositories in version 2.1.334, dated December 1, 2026. It began naming the repository and could switch to another one. Diff comments improved alongside it: they usually, but not always, told Claude which repository they referred to.